**Q: Tokens carry `"env": "prod"` and `"groups": ["deployers", "readers"]`. I need both checked in an Anthropic federation rule. Which matcher handles which?**

Split them by type. The `claims` matcher in Workload Identity Federation maps top-level claim names to required exact string values, which suits `env`. A list such as `groups` needs a `condition` written in Common Expression Language (CEL), as do nested, numeric, boolean and map claims.

```json
{
  "match": {
    "claims": {"env": "prod"},
    "condition": "\"deployers\" in claims.groups"
  }
}
```

Prefer the static matchers wherever they can express the constraint. A CEL condition is a security boundary, and an expression that evaluates to `true` for more inputs than you intended grants broader access than you intended.